When a new project team forms at his construction firm, Tomasz wants a script to give its members access to a shared Zoom whiteboard, check who already has access, and remove people who have moved on. He searches for a user-level permission and finds none.

The classic OAuth scopes reference in the partner-built Zoom plugin for Claude (anthropics/knowledge-work-plugins) lists whiteboard collaborator scopes only in admin form. A scope is a named permission tied to a set of Zoom APIs. `whiteboard_collaborator:read:admin` covers Get collaborators of a whiteboard. `whiteboard_collaborator:write:admin` covers three APIs: updating whiteboard collaborators, sharing a whiteboard to new users or team chat channels, and removing a collaborator from a whiteboard.

Tomasz requests the read scope to see the current list and the write scope to share, update and remove.